**Edited and deleted messages in a Claude Tag thread**

Claude Tag, the Claude app for Slack, has already read your original message by the time you edit or delete it. An edit reaches Claude as a new update in the thread, so it may or may not act on the change, and the edit never undoes work already in progress. A deleted reply doesn't reach Claude at all. To retract something, say so in a new reply, such as "ignore that, do X instead", or start a fresh thread for a clean session.